**Q: Older model means cheaper model, surely? I've been treating Claude Haiku 4.5 as the budget pick.**

Claude Haiku 5.5 starts lower. Base prices per million tokens (MTok), input then output, are:

| Model | Input / output |
| :-- | :-- |
| Claude Haiku 5.5 | From $0.10 / $0.50 |
| Claude Haiku 4.5 | $1 / $5 |
| Claude Sonnet 5.6 | $2 / $10 |
| Claude Opus 5.6 | $4 / $20 |
| Claude Fable 5.2 | $8 / $40 |

Note the word "from" on Claude Haiku 5.5: those figures are a starting price. Claude Haiku 4.5 does cost less than the Sonnet, Opus and Fable models shown. Requests sent through the Batch API are 50% off.